Workspace-scoped access is the rule that governs custom Skills, the Agent Skills that you upload yourself to the Claude API. A custom Skill is open to the entire workspace it was uploaded to. It is not tied to an end user, a conversation or a session. Every API key that has access to the workspace can do three things with any custom Skill stored there: read it, use it and delete it.